**Q: Sometimes I just need to poke at our Claude Console organization from my laptop's shell. Should I mint an admin key for that?**

A token with the `org:admin` scope is the better match. It's a short-lived credential for managing the whole Claude Console organization, and it suits two situations: a person at a terminal, like you, and an automated job whose platform has an identity provider.

As a person, you get one by signing in with the `ant` CLI and the `org:admin` scope, which requires the admin role. An automated job gets one through Workload Identity Federation. A Console Admin API key fits other cases: a job with no identity provider, or a tool that takes only a key.